`com.anthropic.claudeforintune` is the bundle ID of Claude for Intune, the managed Claude app for iOS and iPadOS on Enterprise plans. Admins use it to add the app to a Microsoft Intune app-protection policy, because Claude for Intune is not yet in Microsoft's list of protected apps and can't be searched for there. In the policy's Apps tab, click "+ Select custom apps," type the bundle ID, and select it so it shows under Selected Apps before clicking "Select." Then confirm it appears under Custom apps before clicking "Next."